**Checking what Claude has run and what comes next**

To confirm that last Friday's report ran, or to see which recurring jobs are coming up, you need a list of your scheduled tasks and their runs. Claude keeps both in one place: every task you've created can be viewed there, along with past and upcoming runs. That place is the **Scheduled** page, reached from the left sidebar, under **Explore**, or at claude.ai/scheduled-task. It serves users of scheduled tasks on Claude's paid plans.